To resume a Claude Messages API conversation that used async tools (slow tools run in the background), an application has to persist the history at the right moment. That moment comes immediately after the running calls have been ended, whether the loop finished normally or stopped on an error. By then `messages` holds the unsent final results and a `failed` result for every stopped call. Claude sees none of these until the conversation is sent again, because the cleanup contacts no endpoint. In Anthropic's Python tutorial, that cleanup is `end_running_calls()`.